**EFS for downstream customers: open to any vendor?**

No. EFS stands for Enterprise Frontier Safeguards, and on December 17, 2026, Anthropic announced that companies could offer it to their own customers, with limits on both sides. The company making the offer had to be approved, and it could offer EFS only to its eligible customers, which isn't necessarily all of them. Offering EFS was in beta at that date. Before planning around it, read "Offer Enterprise Frontier Safeguards to your customers" and check the list of platforms where it's available.